The value-creation-plan skill in Anthropic's anthropics/financial-services repository runs through six steps in order: baseline assessment, value creation levers, EBITDA bridge, 100-day plan, KPI dashboard and output. Step 1, the baseline assessment, establishes the acquired company's starting point. It looks at current revenue, EBITDA and margins; organizational structure and capabilities; key operational metrics by function; the strengths and gaps of the management team; and any quick wins already identified during diligence.